An `api_keys` entry in the effective organization settings response of Anthropic's Compliance API is a metadata record for one Compliance Access Key, and it never includes the secret value:

```json
{
  "type": "compliance_api_key",
  "id": "apikey_01Hx7k2mP9nQ4rS6tU8vW0xY",
  "name": "Compliance Export Key",
  "scopes": ["read:compliance_activities", "read:compliance_org_data"],
  "is_active": true,
  "created_at": "2026-03-14T09:30:00Z",
  "created_by_id": "user_01Jz3a4bC5dE6fG7hI8jK9lM",
  "expires_at": null
}
```

`created_by_id` is the ID of the user who created the key, or `null`. A deactivated key remains in the array with `is_active: false`, which lets you review past access.